One code path can fetch content or metadata for every file that a chat message lists as generated in the Claude Compliance API, with no check of ID prefixes. The `generated_files` array mixes `claude_file_...` and `claude_gen_file_...` IDs. The file endpoints (`/v1/compliance/apps/chats/files/*`) handle only the first of those forms. Both forms work on the generated-file endpoints, so send the whole array's IDs to `/v1/compliance/apps/chats/generated-files/*`.